Support for Microsoft.Extensions.AI `IChatClient` is one of the features of the official Anthropic C# SDK. The integration lets an application built on Microsoft.Extensions.AI use Claude, and it includes function invocation. It sits beside the SDK's other tool-related features: tool use through the Messages API, and the beta `BetaToolRunner`, which runs automatic tool execution loops.